A school librarian has been asked to help colleagues with AI questions, yet she couldn't say how a chatbot differs from the other software people call AI. She has one free period and wants a grounded introduction aimed at people who work in schools.

The lesson "AI capabilities and limitations" in Claude Academy's AI Fluency for K-12 Educators course suits her. Its video runs 12 minutes and covers what generative AI is, how it works at a high level, and what that means for using it. By the end of the lesson she should be able to do three things: define generative AI and say how it differs from other AI types, recognize its key characteristics and technological foundations, and identify its major current capabilities and limitations. The lesson also includes a hands-on exercise called "Testing the edges" and a short reflection.